# How skill-creator adapts its loop to Claude.ai

The skill-creator skill, part of the anthropics/claude-plugins-official GitHub repository, guides Claude through building and improving skills. A skill is defined by a SKILL.md file of instructions. On Claude.ai the skill keeps the same core workflow of draft → test → review → improve → repeat, but it changes some mechanics because Claude.ai doesn't have subagents, the separate workers that Claude can spawn in other environments to run tests independently.

Testing changes first. Without subagents there is no parallel execution, so Claude takes the test cases one at a time. For each one it reads the SKILL.md of the skill under test and follows those instructions itself to accomplish the prompt. Baseline runs are skipped. The skill-creator skill admits that this is less rigorous than using independent subagents, since the Claude that wrote the skill is also running it and has full context. It still calls the exercise "a useful sanity check" and says that the human review step compensates.

Measurement changes next. Quantitative benchmarking is dropped because it depends on baseline comparisons, which aren't meaningful without subagents, and the user's qualitative feedback takes its place. Blind comparison, an A/B judgment between two outputs, also needs subagents and is skipped.

Review may move into the chat. If a browser can't be opened, as when Claude.ai's VM has no display or the work is on a remote server, Claude skips the browser reviewer entirely and shows the prompt and the output of each test case in the conversation. A file that the user needs to see, such as a .docx or .xlsx, is saved to the filesystem, and Claude says where it is so that the user can download and inspect it. Feedback is then requested inline.